A repeated question about what kind of work the user does, possibly followed by the guided setup starting over as a new task, can appear each time a Windows virtual desktop resets without keeping the user's data. This behavior belongs to Claude Desktop on third-party (3P), version 20.3155.0 or later. A temporary Windows profile suppresses the question. So does a profile folder created less than a day ago, provided that the desktop also has a profile tool such as Citrix Profile Management, runs multi-session Windows, or is a remote session.